**Q: Snapshot or short link for sharing a Grafana dashboard: what's the difference in the API?**

They are separate endpoints in the grafana-api skill's reference (grafana plugin, anthropics/claude-tag-plugins).

`POST /api/snapshots` creates a snapshot from a dashboard's JSON and returns a share key. Its body is `{"dashboard":{...},"expires":<s>,"external":bool}`, where `expires` is in seconds.

`POST /api/short-urls` takes only a `path`, with no host, and returns `uid` and `url`:

```json
{"path": "d/abc/my-dash?from=...&to=..."}
```

Because the path can carry `from` and `to`, a short URL is useful for sharing a dashboard with a specific time range pinned.